**To cut latency, I'd like to fire off tool calls the moment a `tool_use` block finishes streaming from the Claude API. Any catch?**

There is one: the response can still be refused after that block is complete. When a refusal follows a finished `tool_use` block, `stop_reason` becomes `"refusal"` in place of `"tool_use"`, and a tool call from a refused response must not be run. A well-formed block therefore doesn't tell you that the call is safe to execute.

In a stream, `stop_reason` arrives in the `delta` of the `message_delta` event. Hold the tool call until you have read it. If the value is `refusal`, skip the call and discard the blocks you received, since they belong to an incomplete response.